**I've been grabbing the session ID from the result message in the Claude Agent SDK, but I'd like to log it sooner, while the agent is still working. Is it exposed earlier, and is it the same in Python and TypeScript?**

It is exposed earlier, on the init `SystemMessage`, which arrives before the result message. The location differs by language. In the TypeScript SDK, the session ID is a direct field on that init message. In the Python SDK, it is nested one level down, inside `SystemMessage.data`. Keep this difference in mind when you port code between the two SDKs.

The `session_id` field on the result message (`ResultMessage` in Python, `SDKResultMessage` in TypeScript) remains available too, on both successful and error results.